**What text does the server actually look at when it judges a call under `auto`?**

Under the `auto` permission policy in Claude Managed Agents (beta), the server evaluates each tool call, and two kinds of text are taken as your instruction: the text in `user.message` events and the description in a `user.define_outcome` event. End-user text that you relay is included, so a customer's words forwarded in a `user.message` are treated as coming from you. `auto` can read earlier tool results as well, and text inside a result can influence how a later call is evaluated. When relayed end-user text or text in a tool result should not be enough to make a tool run, give that tool `always_ask`.